**Q: I've shipped LLM features for a while, and I'm now moving a project to Claude. What's the range of prompting techniques I should know about?**

Prompting techniques for Claude include clarity, examples, XML structuring, role prompting, thinking, and prompt chaining. Those six mark out the range, from basics such as clear writing and providing examples through to chaining prompts together. All of them are covered on one Claude docs page, "Prompting best practices", which is the living reference and the place to start. That same page carries model-specific tuning guidance for Claude's latest models, so it is worth reading even if the technique names are already familiar from your earlier work.